# How to install the Anthropic SDK for PHP

The Anthropic SDK for PHP is the library that gives PHP applications access to the Claude API. It is distributed through Packagist, the package registry that Composer draws from, under the name `anthropic-ai/sdk`. The code itself is kept in the repository `anthropics/anthropic-sdk-php`. The two names differ, and Composer needs the Packagist name.

**Step 1: Confirm the PHP version.** The SDK requires PHP 8.1.0 or later. A project that runs on an older release has to move up to at least 8.1.0 before it can use the library.

**Step 2: Add the package.** From the project directory, run:

```sh
composer require "anthropic-ai/sdk:^1.25.0"
```

This command names the package and the version constraint `^1.25.0` in a single quoted argument.

**Step 3: Make sure an HTTP client is present.** The SDK needs an HTTP client that implements PSR-18, the PHP-FIG standard for HTTP clients. If the project already has a PSR-18 client installed, this step is finished. If it has none, add Guzzle:

```sh
composer require guzzlehttp/guzzle
```

Guzzle is the suggested addition only for projects that lack a PSR-18 client. The actual requirement is PSR-18, so an application with another compliant client installed does not have to add Guzzle.

After these three steps, the project has a supported PHP version, the `anthropic-ai/sdk` package and an HTTP client, which together are what the Anthropic SDK for PHP asks for before the first call to the Claude API.